**History bookkeeping in a long-running manual loop with compaction (Claude API)**

An agent that owns its loop on the Messages API also owns its `messages` list. Server-side compaction (beta `compact-2026-01-12`, a `compact_20260112` edit in `context_management`) and async tools, whose slow calls are answered right away with `status: "running"`, raise the stakes on how that list is kept.

**When to continue.**

| `stop_reason` | Continue? | Run tools? |
|---|---|---|
| `tool_use` | Yes | Yes |
| `pause_turn` | Yes | No |
| `compaction` | Yes, if `pause_after_compaction` is set | No |
| `end_turn` | Only while an async call is still running | No |

**What to append.** On a `tool_use`, `pause_turn` or `compaction` turn, store `response.content` whole. Keeping just the text would discard the `tool_use` blocks. Each `tool_result` names its call through a matching `tool_use_id`.

**What not to tidy.** After a compaction summary it is tempting to prune older entries. With async tools, two items deserve protection: any call that was still running at the summary, and that call's most recent result before it. Dropping or editing either can fail the prefix check of preserved thinking.

Compaction is not the only trigger. Introducing the wait tool entry, altering that entry, or editing a result placed ahead of a response with a thinking block can also fail the check. Sending a running result or a late result does not.

**What a failure costs.** There is no single answer, because the outcome of a failed prefix check varies with the model. When the agent switches models, confirm the outcome for the new one.